**We've set up ethical walls and access rules in PointOne. Does connecting Claude give people a way around them?**

It does not, according to PointOne's listing in the Claude marketplace, which says: "All actions remain subject to the user’s permissions, firm settings, ownership restrictions, and ethical walls." PointOne is an AI-powered timekeeping and billing-compliance platform for law firms, and its connector lets Claude work in the signed-in user's workspace. The four limits cover everything done through the connector, from finding clients and matters to updating time entries, stopping timers, submitting eligible entries for billing, or an authorized administrator's request for a firm-wide summary.